Rate limits for a Claude Platform workspace are set on one page of the Claude Console, and spend limits for that same workspace are set on another. A workspace is a unit that separates a project, environment, or team within an organization, and resource limits can be assigned to each additional workspace you create. Configuring both kinds of limit means visiting both pages.